At a property management company, an office lead reviews actions that an agent proposes before they run. When she rejects one, she wants to attach a reason, and the developer has been pasting her reasons into a follow-up chat message.

Managed Agents sessions in the Claude API (beta) have a `user.tool_confirmation` event that approves or denies a pending tool execution. Its `result` is either `"allow"` or `"deny"`. A denial can carry an optional `deny_message`, with a maximum length of 10000, that gives context for the decision:

```json
{
  "type": "user.tool_confirmation",
  "id": "<event id>",
  "tool_use_id": "<id of the tool use event>",
  "result": "deny",
  "deny_message": "This tenant already renewed. Do not send the notice."
}
```

The `deny_message` field is only allowed when `result` is `"deny"`, so the approval path must leave it out.